A plant geneticist worked on a lab desktop during the week and a home laptop on weekends. After transferring projects from the laptop, he tries to fetch the rest from his phone on the train and gets nowhere. Work from the standalone Claude Science app is saved on the computer where the app was used, so each machine holds its own projects, and app work can't be added to Claude from a phone.

He repeats the steps on each computer where he used the app: quit the app if it's open (closing the window isn't enough), open claude.ai/move-claude-science signed in to the right account and organization, choose the **orgs** folder inside the Claude Science folder, and choose the projects. On Team and Enterprise, an admin may need to allow adding work first.